Nothing in Anthropic's list of role packages fits the facilities team at a museum, and the one that the museum's fundraisers use needs changes to suit their own tools. The systems manager wants a way to make a new package and to adapt an existing one.

The cowork-plugin-management plugin in the anthropics/knowledge-work-plugins repository serves both needs. It creates new plugins or customizes existing ones for an organization's specific tools and workflows. A plugin is a bundle of skills, connectors, slash commands and sub-agents for a job function.

Unlike the other ten plugins in the repository, cowork-plugin-management lists no connectors, the links that wire Claude to external tools via MCP servers. Anthropic suggests using it, or following the standard plugin file structure by hand, to create plugins for roles and workflows it has not covered yet.